A Managed Agents session reports its work as a log of events, while assistant-ui displays a list of messages, so something has to turn one into the other. In the assistant-ui × Claude Managed Agents quickstart, a Next.js spreadsheet analyst chat app in anthropics/claude-quickstarts, that conversion is a fold over each session's event log, and it is implemented in `lib/managed-agents/reducer.ts`.